# Questions about where details go in a Claude eval's files

These answers cover the layout of the `/claude-api build-eval` workflow: rows in `results.jsonl`, transcripts in `traces/<id>_rep<k>.json`, and report settings in `.claude/hillclimb/<flow>/_state.json`.

*I want the eval table grouped by task type. Which field controls that?* The first element of the row's `tags` list does. Whatever is in `tags[0]`, be it topic, task type or difficulty bucket, becomes the section header.

*Readers need to see a case's language at a glance. Is that a tag?* Yes. Entries after the first are drawn as chips beside the prompt in both the eval view and the transcript view. Difficulty, source and user segment suit chips as well.

*What about raw annotator notes?* Store them in `meta`, along with provenance IDs. That field travels with the row and is never rendered.

*Where do tool arguments go in a trace?* Each call is a separate `{role: "tool_call", name, content}` entry, and `content` holds the arguments, pretty-printed. The tool's output follows as `{role: "tool_result", content}`.

*Does extended thinking get its own turn?* No. It goes in the optional `thinking` field of the assistant or `tool_call` turn that it came before.

*My metric name needs a unit and a qualifier. Can the label hold them?* Labels declared under `metrics` in `_state.json` should stay within 14 characters, so write those details in `metrics.md`.

*The full report viewer has no built-in price for my model. Where do rates go?* Add a map of the form `prices: {model_id: {in, out}}` to `_state.json`. When cost is derived from token usage, prompt cache writes count at 1.25 times the input rate.